**Certificates**, on a Claude Enterprise MCP tunnel's page in claude.ai, shows whether the tunnel has hit its limit of two certificate authorities (CAs): two entries that aren't revoked fill it, even expired ones. Take the first case that fits.

1. A replacement is partway done and setup didn't stop at the limit: carry on with the old fingerprint from your records and free nothing.
2. Two clusters or first hosts each use one of the CAs: remove one install.
3. Anything else: revoke an unused certificate.